**The `httpx2` variant of httpx-aiohttp**

The `httpx2` variant is the only part of httpx-aiohttp that the Anthropic SDK for Python vendors, that is, copies into its own repository. It consists of three files taken from the published `httpx_aiohttp-0.2.0.tar.gz` sdist (source distribution):

```
src/httpx_aiohttp/httpx2/{__init__,client,transport}.py
```

The upstream package also has an httpx-1.x variant, and that variant is not vendored.